**`ending_at` in the Claude Enterprise cost report**

`ending_at` is an optional query parameter of `GET /v1/organizations/analytics/cost_report`, the legacy Claude API cost report for Claude Enterprise plans (scope `read:analytics`). It sets the exclusive end of the range that begins at `starting_at`. When omitted, it defaults to now or `starting_at` + 31 days, whichever is earlier. A range may span at most 31 days. If `starting_at` or `ending_at` falls in the last second of a minute, such as 23:59:59, it counts as the start of the next minute.

```
GET /v1/organizations/analytics/cost_report?starting_at=2026-03-01T00:00:00Z&ending_at=2026-03-08T00:00:00Z
```